**Q: I remember a caveat about "Covered Models" in the Claude Messages API's data handling terms, and I've always filed it under HIPAA. Have I got that right?**

You have it attached to the wrong program. The Messages API (`/v1/messages`) is eligible under two data handling programs, zero data retention and HIPAA readiness. The Covered Models restriction appears on the zero data retention status, which reads "Eligible (restrictions apply to Covered Models)". The HIPAA status reads simply "Eligible", with no such note beside it. Move the caveat in your notes: both programs are marked eligible, and the stated Covered Models restriction belongs to zero data retention.